A sailing school tells the maker of its lesson-planning tool that it no longer wants to keep retained Claude conversations in its own bucket. The developer's first thought is to flip the project's switch off and update the request code next sprint.

That order is backwards. The school is leaving Enterprise Frontier Safeguards (EFS) on Amazon Bedrock, and the same procedure applies to an end customer who loses approval. First, the platform sends the school's requests without a project. Second, it disables the enrollment:

```bash
aws bedrock put-trusted-access-program-project-enrollment \
  --program-identifier anthropic-efs \
  --project-identifier "$PROJECT_ID" \
  --opt-in disabled \
  --region us-east-1
```

After the second step, any request that still names the project can fail with a 400 error. The school should also know that without EFS, Amazon stores and reviews its retained requests.